Web access is switched on for a grocery price-comparison agent, yet every lookup comes back with no page and no search result. The developer checks the Claude Managed Agents environment, the setup that the session runs in, and finds this Python SDK call:

```python
environment = client.beta.environments.create(
    name="my-dev-env",
    config={
        "type": "cloud",
        "networking": {"type": "limited", "allow_package_managers": True, "allow_mcp_servers": True},
    },
)
```

Under `limited` networking, `web_search` and `web_fetch` reach only the hosts in `allowed_hosts`. This configuration lists none, so both tools return nothing. The remedy is to list the supermarket sites that the job reads in `allowed_hosts`. Each entry has a second effect: a listed host is open to the sandbox as well as to the two web tools.